The List local sessions endpoint of the Claude Compliance API can be called from a shell with a short curl command that names the URL and sets two headers:

```bash
curl https://api.anthropic.com/v1/compliance/apps/sessions/local \
    -H 'anthropic-version: 2026-10-21' \
    -H "Authorization: Bearer $ANTHROPIC_COMPLIANCE_API_KEY"
```

The first `-H` option sets the API version to `2026-10-21`. The second passes the compliance API key as a bearer token, taken from the environment variable `ANTHROPIC_COMPLIANCE_API_KEY`. The command performs a GET request and returns the first page of local sessions that the key may read.